**My Claude Code Stop hook reads `background_tasks` and treats a Monitor's script as a `shell` entry. Is that assumption still safe?**

No, not from version 2.1.329 onward. Claude Code 2.1.329 changed Stop hooks and SubagentStop hooks so that `background_tasks` lists a Monitor's script as `monitor`. It was previously listed as `shell`. A hook of either kind that finds Monitor scripts by matching on `shell` needs to match on `monitor` to keep finding them in that version.